Two services at a crossword publisher keep records of the same notifications from the puzzle-checking agent. One stores an identifier from the request headers, the other stores one from the JSON body, and the developer is about to build a lookup table to match them.

No table is needed. In a Claude Managed Agents webhook (Anthropic's signed POST about a resource changing state), the `webhook-id` header and the body's top-level `id` hold the same value, for example `whe_9d5c1f7e...`. It identifies the event rather than the delivery attempt, so it is unchanged on every retry, and either copy works for skipping duplicates. In Flask with the Python SDK:

```python
event = client.beta.webhooks.unwrap(
    request.get_data(as_text=True),
    headers=dict(request.headers),
)
key = event.id   # same value as request.headers["webhook-id"]
```

The headers go to `unwrap()` untouched. The nested `data.id` is a different, deprecated field and is not the deduplication key.